# Style guide: writing tool definitions that Claude's tool search can find

On the Claude Messages API, the tool search tool matches against tool names, descriptions, argument names and argument descriptions. A deferred tool (`defer_loading: true`) loads only after a search finds it, so wording determines what Claude gets to use.

**Rule 1: start each name with its service or resource.** Names such as `github_create_issue` and `github_list_branches` share a prefix, so a single search can match the entire GitHub group. Do the same with `slack_` and the rest. Large groups interact with the result cap: a search returns no more than 5 tools by default, and Claude can pass `limit` (an integer from 1 to 10,000) in the search input to get a different number.

**Rule 2: describe the job in the user's words.** Names and descriptions should be clear and descriptive. If people say "bug" and "ticket", put those keywords in:

```json
{
  "name": "github_create_issue",
  "description": "Open a GitHub issue to report a bug or file a ticket",
  "input_schema": {
    "type": "object"
  },
  "defer_loading": true
}
```

**Rule 3: exempt the busiest tools.** The 3–5 tools called most often should stay non-deferred.

**Rule 4: announce the categories.** Give the system prompt a short section on what can be searched, such as "You can search for tools to interact with Slack, GitHub, and Jira."

**Rule 5: revise from evidence.** Track which tools Claude discovers, and rewrite the descriptions of tools that should have surfaced but did not.